A woodworker who posts project videos sees that subscribers jumped last month while average viewing time slipped, and she cannot tell which videos or changes caused either movement. She has plenty of numbers but no explanation for them.

The Claude marketplace lists a plugin for this kind of question, called YouTube Analytics - Automations.app. According to its listing, the plugin analyzes YouTube Studio and authorized channel reports to find what is driving four things: reach, watch time, retention and subscribers.

Her question touches at least two of those four measures, since she wants to know why subscribers rose and why watch time fell. The material that the plugin works from is YouTube Studio together with reports for a channel where access has been authorized, so her own channel's reports would be the input for the analysis.